Reaching clinical data in Epic, Oracle Health (Cerner), MEDITECH, athenahealth, OpenEMR, HAPI or another conformant SMART-on-FHIR R4 server is the job of a local stdio MCP server in anthropics/healthcare called mcp-server-fhir. Access relies on the SMART client_id the organization already registered with its EHR (electronic health record system). The project is pre-release and experimental. Evaluation on test or sandbox FHIR servers is the intended use, there has been no validation for clinical use, and the README warns against aiming the write tools at a production EHR.